# Keep only your organization ID and restrictions on disk

**Keep only your organization ID and restrictions on disk** is a switch in the Enterprise Admin Console. On Claude Desktop 2.7032.0 and later, in third-party (3P) deployments, it also stops the app's crash reports, and it does so even while `disableEssentialTelemetry` is `false`. The switch doesn't cover all of essential telemetry. As long as `disableEssentialTelemetry` stays `false`, error stack traces and performance timings still leave the device.